Claude's tool calls have to stay in the conversation history when you write the agent loop yourself against the Messages API, and every result has to point at its call. Keeping only the text of a response would lose the `tool_use` blocks, so the whole content of each continuing turn goes back in:

```python
messages.append({"role": "assistant", "content": response.content})
```

The link between an answer and its call is the matching `tool_use_id` on the `tool_result`.